A 2xx response is what an Anthropic Managed Agents webhook handler should return once it has either handled an event or chosen to ignore it. Any other response triggers a retry. The setup guide for the claude-quickstarts Slack bridge warns that repeated failures have a cost beyond retries: about 20 consecutive Anthropic delivery failures auto-disable the endpoint. An event that the handler deliberately ignores therefore gets a 2xx as well.